`{"type": "block"}` is the action that wins ties within a precedence level in Claude Tag. In an Anthropic-hosted environment, Agent Proxy finds the first level of Bundles (channel, workspace, Slack defaults, then wider) where a domain entry or Bundle credential matches the request. If one of the matches there is a block entry, the request is refused, whatever allow entry or credential matches beside it. With no block among them, so that only an allow entry or a credential matches, the request goes through. These entries belong to the beta Claude Tag API for Claude Enterprise organizations.